**How to announce unified Claude to your employees**

These steps are for a Claude Enterprise admin who is moving staff to unified Claude, the experience that merges chat and Cowork, using the end-user rollout kit on Claude Academy. Unified Claude isn't yet offered to organizations with zero data retention for Claude Code, the HIPAA-ready configuration, or customer-managed encryption keys.

1. **Set two dates.** The announcement names a start date for a pilot group or team and a later date when everyone else follows.
2. **Choose the format.** The announcement template has an email version, with the subject line "Chat and Cowork are becoming one Claude on [date]", and a shorter version for your internal messaging tool.
3. **Prepare the linked pages.** The email points readers to "What's changing for you" and to the end-user FAQ. Put a link to the FAQ on your intranet as well.
4. **Fill in the blanks.** Replace the bracketed dates, group name, links, and messaging channel or helpdesk contact, then sign with your own name.
5. **Send it a few days before each group gets access.** In a staged rollout, the timing follows each group's own start date.
6. **Follow with the quick-start.** It is meant for the first week a group has access.

Two reassurances matter to readers. The first is continuity: their chats, projects and session history carry over to the unified experience, although sessions they ran locally stay on that computer. The second is effort: nothing has to be installed. An employee who still doesn't see the new experience on their start date should refresh the Claude app.